**Q: Python SDK, org-wide rate limits. How do I read them?**

Call `client.beta.organization.rate_limits.list(**params)`. The method sits in the beta namespace of the Anthropic Python SDK, sends GET /v1/organizations/rate_limits, and returns `SyncPageCursor[BetaOrganizationRateLimit]`.

```python
limits = client.beta.organization.rate_limits.list()
```

`list` is the only method on this organization-level resource, so you won't find `retrieve`, `update` or `delete` there. A separate, similarly named resource covers a single workspace: `client.beta.organization.workspaces.rate_limits` has both `list` and `update`, takes a `workspace_id`, and works with `BetaWorkspaceRateLimit` objects.